The `skills-2025-10-02` beta header changes how the Claude API's Get Skill Version endpoint (`GET /v1/skills/{skill_id}/versions/{version}`) reads its `version` path parameter. On requests that carry this header, a skill version is identified by its Unix epoch timestamp, for example "1759178010641129", rather than by a version ID. The path then looks like this:

```
GET /v1/skills/{skill_id}/versions/1759178010641129
```